No investment advice, no trade recommendations, and no trade placement: those are the stated limits of one portfolio analytics connector for Claude. The questions and client context come from the financial advisor, and the connector's part is to supply objective portfolio insights and analytics. This advisor-driven arrangement is described in the claude.com marketplace listing for BlackRock Advisor Center.